**Security briefing: how credentials can leave a self-hosted Claude Managed Agents setup from a developer's machine**

Developers who log in with `cma-server-admin login` get an `ant` CLI profile named `cma-server`. This briefing covers three ways that a credential meant for the self-hosted server can reach Anthropic's hosted API, and the control for each.

**Request contents.** The `ant` CLI can send a request to `api.anthropic.com` whenever `ANTHROPIC_BASE_URL` is absent from the terminal. Keys, secrets and any other data in that request go along. Passing or activating the profile doesn't rule this out. One example is `ant auth logout`, after which commands other than `ant beta:worker` no longer use the active profile. *Control:* export the variable with the server's URL.

```bash
export ANTHROPIC_BASE_URL=https://cma.example.com
```

**Environment keys.** A worker sends an environment key, and `ant beta:worker` commands ignore `--profile` altogether. A worker started in a terminal that lacks the variable can therefore send its key to `api.anthropic.com`. *Control:* set the variable before starting a worker. *Response:* if the key did go to `api.anthropic.com`, replace it. Environment keys are created with the `admin` role or the server API key.

**The developer's token.** Claude Code can send the token from the identity provider to the Claude API when `cma-server` is the default profile. *Control:* anyone who uses both tools makes a different profile the default, and passes `--profile cma-server` to `ant` commands other than `ant beta:worker` when they want the login's profile. Claude Code also reads `ANTHROPIC_BASE_URL`, so it stays out of the terminal where the variable is exported.